An engineer working on a warehouse inventory agent configured only one tool to need human sign-off. To her surprise, a call to a different tool also stopped and waited for a decision, and she wants to know which calls can do that.

Claude Managed Agents evaluates a tool call against the tool's `permission_policy`, and the outcome `ask` means the client has to decide whether the call proceeds. Two configurations lead there. One is `permission_policy: { type: 'always_ask' }`. The other is `{ type: 'auto' }`, in the case where the server reached no determination about the call.

A tool set to `auto` can therefore still come back to the client for a decision. Her code should expect `evaluated_permission === 'ask'` on tool-use events from tools under either policy, and answer those events with `user.tool_confirmation`.